Suppose three agents read contracts simultaneously in a Claude Managed Agents workflow run (beta), and a fourth then works with what they returned. Their results bypass the session's own agent and go to the workflow program, which picks the next agents, writes prompts for them, and can hand earlier results along. Running agents at the same time, as the program did with the three readers, is called fanning out.